# Worked example: asking Claude one question with the Anthropic Python SDK

The goal is a one-sentence definition of quantum computing from `claude-haiku-4-5`, using the `anthropic<1` Python package in a Jupyter notebook. The example assumes that a `.env` file beside the notebook already defines `ANTHROPIC_API_KEY`.

The first cell reads that file with python-dotenv and creates the API client:

```python
from dotenv import load_dotenv
load_dotenv()

from anthropic import Anthropic

client = Anthropic()
model = "claude-haiku-4-5"
```

Next comes the request, which is complete as written:

```python
message = client.messages.create(
    model=model,
    max_tokens=1000,
    messages=[
        {
            "role": "user",
            "content": "What is quantum computing? Answer in one sentence"
        }
    ]
)
```

The conversation here has a single entry. The Anthropic API models a conversation like a chat, with user messages for what a human writes to Claude and assistant messages for what Claude has generated. Since a person wrote this question, it goes in as a user message.

What lands in the `message` variable is a response object rather than a bare string. It bundles the generated text with metadata about the request. Usually only the text is wanted, and in this basic example one expression retrieves it:

```python
message.content[0].text
```

The result is clean, readable output such as: "Quantum computing is a type of computation that leverages quantum mechanics principles like superposition and entanglement to process information using quantum bits (qubits), potentially solving certain complex problems exponentially faster than classical computers."